**Q: Warp is a terminal, so any agent I use with it has to run on my own machine and be launched by hand from the prompt. Correct?**

No. Warp, the agentic development environment built on an open-source terminal, lets developers run coding agents either locally or in the cloud. Those agents include Claude Code and Warp Agent, which is Warp's own coding agent. Launching is not tied to the terminal window either: users can start agents from any surface via CLI, API or SDK. Warp also gives users a central control plane, a single place from which to manage all of their agents.